**`"methods": null` in a Claude Tag block entry**

`"methods": null` makes a block entry in a Claude Tag Bundle stop every HTTP method. It differs from spelling out `GET`, `HEAD`, `POST`, `PUT`, `PATCH`, `DELETE` and `OPTIONS`, the seven accepted values, because a block entry blocks only the methods it lists. With the full list, a method such as `PROPFIND` still isn't blocked. The Claude Tag API is in beta for Claude Enterprise organizations only.

```json
{"match": {"hosts": ["example.com"], "methods": null}, "action": {"type": "block"}}
```